Rafael's company runs its workloads with a cloud provider, and he has been asked to use Claude Code through that provider. On his first attempt it stops with `Could not load credentials from any providers`.

This message concerns cloud credentials, the identity information that a cloud provider needs before it accepts requests. In Claude Code, four errors fall into this group:

- `Could not load the default credentials`
- `Could not load credentials from any providers`
- `ChainedTokenCredential authentication failed`
- `CredentialUnavailableError`

All four relate to credentials for Amazon Bedrock, Google Cloud's Agent Platform or Microsoft Foundry. Anyone who sees one should turn to the credentials of whichever of those platforms they use with Claude Code. Rafael's team uses Amazon Bedrock, so he starts by looking at the Bedrock credentials on his machine.